Some GoHighLevel requests have nothing to do with conversations: they read or change another part of GoHighLevel, or ask what MakeBox can do there at all. For cases where no other installed skill fits, the Conversations & SMS for GoHighLevel plugin supplies a skill whose description directs that it be used always before the first tool call. That skill is `more-gohighlevel-tools`.